**Q: Our AWS role connection in Claude Tag works fine in #infra, but in a channel we made yesterday Claude just says "injection failed". It's the same request. What changed?**

The agent probably changed. With Claude Tag's federated agent access, a new channel usually gets its own agent, and that agent's identity token carries its own subject, the value that identifies the agent. If your trust policy, attribute condition, IAM grant, VPC Service Controls rule, gateway, or authorization server lists exact subjects, it refuses each new agent until you add that agent's subject. The symptom depends on the connection: Claude reports `injection failed` for an AWS role, Google Cloud identity, or authorization server, or a 401 or 403 from your gateway or a Google API. Check the subject against your **Subject prefix** before adding it.